**Claude Platform on AWS and Claude Models on Google Cloud (Anthropic managed): three shared differences**

Claude Platform on AWS and Claude Models on Google Cloud (Anthropic managed) both offer Claude Managed Agents in beta. Three differences on these platforms affect the choice between a cloud environment and a self-hosted sandbox:

- The self-hosted worker, which runs tool calls on your machines, uses the platform's credentials instead of an environment key.
- Memory stores work only for sessions in a cloud environment.
- MCP tunnels are unavailable with either option, since they are limited to the Claude API.